Why are members asked to reconnect after their organization swaps out an MCP tunnel with the banner "This is a beta tunnel"? The replacement tunnel in Claude Enterprise has a different domain, which gives every connector a new URL. Any connectors skipped during setup are added by an Owner, and the old ones stay until members have connected. Only then does an Owner remove the custom connectors aimed at the old domain, which is done in **Organization settings > Connectors**.